Sent's connector for Claude sends template messages over SMS, WhatsApp and RCS, and it includes features for working with the templates themselves. Claude can search templates by name, status or category, get a template and its variables by ID or by name, and delete unused templates. The template tools are `templates.list`, `templates.get`, `templates.get_by_name` and `templates.delete`.